In the `modernize-verify` command of the code-modernization plugin for Claude Code, a test failure caused by the machine, such as a missing tool or a sandbox limit, is still a failure. Claude explains the cause in the suite's `note`. When the toolchain will not run at all, Claude records the suite with `"executed": 0` and a `note`. A suite in which nothing executed is NOT PROVEN, the lowest of the command's three verdicts, and is not a pass.